**Handing Claude a link to a picture**

If all the code has is a link, the link can go straight into the request. The Python SDK call here asks `claude-opus-5-6` about a hosted JPEG. Its image source omits the `data` and `media_type` fields that a base64 source includes, and it carries only the type and the address. The Messages API source type that works this way is `url`.

```python
import anthropic

message_from_url = anthropic.Anthropic().messages.create(
    model="claude-opus-5-6",
    max_tokens=1024,
    messages=[
        {
            "role": "user",
            "content": [
                {
                    "type": "image",
                    "source": {
                        "type": "url",
                        "url": "https://platform.claude.com/docs/images/vision-example.jpg",
                    },
                },
                {"type": "text", "text": "What is in the above image?"},
            ],
        }
    ],
)
```